# Worked example: a chart tool with three ways to fail

A developer builds a `render_chart` tool with the Anthropic TypeScript SDK. `betaZodTool` defines a tool whose input is described by a Zod schema, and `client.beta.messages.toolRunner()` calls the tool's `run` function and passes the outcome back to the model. Both are beta helpers. `isKnownMetric` and `drawChart` are the developer's own functions.

```typescript
import { betaZodTool } from "@anthropic-ai/sdk/helpers/beta/zod";
import { ToolError } from "@anthropic-ai/sdk/resources/beta/messages";
import { z } from "zod";

const chartTool = betaZodTool({
  name: "render_chart",
  inputSchema: z.object({ metric: z.string() }),
  description: "Render a chart of a metric",
  run: async (input) => {
    if (!isKnownMetric(input.metric)) {
      throw new ToolError(`Unknown metric: ${input.metric}`);
    }
    const chart = await drawChart(input.metric);
    return [
      {
        type: "image",
        source: { type: "base64", data: chart.png, media_type: "image/png" }
      }
    ];
  }
});
```

On success, the async `run` function hands back an array of content blocks, here one base64 PNG image.

**Case 1: an unknown metric.** The tool throws `ToolError`, the class for reporting a tool's error to the model. It takes a string or text blocks. The Claude API rejects an error result that holds any other content.

**Case 2: `drawChart` throws a plain `Error`.** The exception leaves `run`, and its message is converted to a text content block.

**Case 3: the chart renders with broken axes, and the model should see it.** An image can't go inside a `ToolError`, because error results are limited to text. The tool returns the broken picture through the same `return` statement that it uses for a good one, and throws nothing.